**Q: Our domain sits behind an IP allowlist. Which single IP do I add so the MCP Registry can verify us over HTTP?**

There is no such IP. The hosted MCP Registry, currently in preview, runs on Google Cloud. When `mcp-publisher login http` triggers the fetch of `/.well-known/mcp-registry-auth`, the request comes from Google Cloud addresses, not from a fixed address that you could allowlist per request. An IP allowlist that leaves out Google Cloud address ranges makes verification fail, and so does a geo-block that excludes them. Review those rules for the `/.well-known/mcp-registry-auth` path so that the Registry's request gets through, then log in again. Until it gets through, login fails with `token exchange failed with status 401`.